**`classic.SessionStart` for reloading saved values**

`classic.SessionStart` is the hook in which a Claude Code mod (a plugin that extends Claude Code through hooks) should load a saved value again after `/clear`, `/resume`, or `/branch`. Each of those three commands resets the mod's `$.state` to its defaults. Relying on `session.start` alone doesn't restore anything, because that event doesn't fire again after these commands. Without the extra load, the value resets, or the saved value is replaced by its default.